tax-prep, a skill in Anthropic's small-business plugin, produces prep material for a CPA. Its output is never tax advice, and the skill never files anything. To make that framing visible, it tells Claude to open every deliverable with this line: "Prepared for review by your accountant — not tax advice." The skill lives in the GitHub repository anthropics/knowledge-work-plugins.